**Q: Claude ignored my request in a channel and posted "The legacy Claude in Slack bot is retired effective October 5, 2026 and no longer responds in channels." I guess our workspace lost its connection and we need to pair it again?**

The pairing is intact, so there's no need to redo it. This notice appears when the Slack workspace is paired with your Claude organization but the **Claude Tag version** setting, on either the channel or its workspace, is set to **Legacy (disabled)**. In that state Claude replies to a channel mention with the notice and doesn't carry out the task. Change the setting to **New** on the **Advanced** tab of the channel's or workspace's page at `claude.ai/admin-settings/claude-tag`.